**Q: Do backups get encrypted with our customer-managed key on Claude Enterprise, or only live conversations and the files attached to them?**

Backups and snapshots inherit your key. With customer-managed encryption keys (CMEK) on Claude Enterprise, your key encrypts chat content, and that content includes skills and plugins. Attachments are covered in both places: files attached to chats and files attached to projects.

Skills that your connectors provide carry two exceptions. The cached lists of those skills and the saved approvals for them are encrypted with Anthropic's key instead of yours.